**A Foundry option that matches Google managed model coverage**

Teams that use adaptive thinking (Claude choosing per request whether and how long to think) on Claude Models on Google Cloud (Google managed) will find the same supported models in one Microsoft Foundry option. That shared set covers Claude Haiku 5.5; Claude Sonnet 4.6, 5, 5.5 and 5.6; Claude Opus 4.6, 4.7, 4.8, 5, 5.5 and 5.6; and versions 5, 5.1 and 5.2 of both Claude Fable and Claude Mythos. Access is by the Messages API, and the matching option is Microsoft Foundry (hosted on Anthropic).